**Q: I'm new to Claude Code. Is there an example from Anthropic of using it to replace an old file-exchange setup, and what would I even type?**

Anthropic's Code Modernization Playbook has one. Its sample scenario for integration modernization describes a logistics company that used Claude Code to transform its FTP-based partner integration system into a modern REST API platform. The legacy system is written in Bash and the new REST API design in TypeScript. The scenario's example prompt is:

"Convert this FTP-based file exchange protocol to a REST API design that supports real-time updates"

The playbook says the company worked through prompts like this one, so it is an example rather than the only instruction. Before-and-after code accompanies the scenario: a Bash script that fetches partner CSV files over FTP, and a TypeScript `ShipmentAPIRouter` class.